**Getting page 2 of the federation issuers list**

*I'm scripting against the Claude API's beta endpoint `GET /v1/organizations/federation_issuers`. It has a `page` parameter, so I just send `page=2`, then `page=3`, right?*

No, `page` isn't a page number. It takes an opaque cursor, a string that the API gives you in the `next_page` field of the previous response. Treat it as a token to hand back unchanged.

The loop works like this. Make the first request with no `page`, which is optional. Read `next_page` from the response. If it holds a string, repeat the request with that string as the `page` query parameter. When `next_page` is null, there are no more results and you stop.

Every request in the loop needs an OAuth access token with the `org:admin` scope, as Admin API keys are not accepted.